The `/analyze` skill in Anthropic's Data Analyst plugin names four situations in which it should be used. They are looking up a single metric, investigating what is driving a trend or a drop, comparing segments over time, and preparing a formal data report for stakeholders. Its description sums up the range as "from quick lookups to full analyses."